Suppose a developer wants a client ID today, but the identity provider configuration won't be ready until next week. The Claude Console allows registering the Linked billing (beta) app first and completing its authentication later, with the app's page warning about the next setup item until that work is done. During creation two prompts come up, one for client authentication and one titled **API authentication**, and the button that defers each of them is **Skip for now**.